**How personal data can reach Claude's training set**

Personal data can end up in Claude's training material by four routes, as Anthropic tells customers of commercial products like the Anthropic API and Claude for Work. It may appear in public Internet content. Third-party businesses may supply datasets containing it under commercial agreements. Users and crowd workers may include it in data they provide. The last route depends on permission: customers can allow Anthropic to use their data to improve Claude, and Anthropic's example is Claude Code sessions shared through the Development Partner Program.